**I'm denying a tool call in the Claude TypeScript SDK's tool runner by pushing the assistant message, but the tool still executes. Why?**

Pushing only the assistant turn doesn't stop anything. The tool runner (beta) is the SDK helper that calls the Claude API, executes your tool functions and feeds results back, yielding each assistant message before the tools run. To take over from that loop in TypeScript, push the assistant message together with a user message that holds your own results:

```typescript
runner.pushMessages(
  { role: "assistant", content: message.content },
  { role: "user", content: toolResults }
);
```

Here `message` is the yielded assistant message, and `toolResults` must contain a `tool_result` for every tool call in it. Only with that complete set does the take-over keep your functions from running.